**Reducing errors when a task for Claude is complex**

Asking Claude to do every part of a complicated job at once leaves more room for mistakes and inconsistent results than giving it one manageable piece at a time. Splitting the work lets Claude focus fully on each piece, and accuracy goes up as a result. This approach is called chaining prompts. The advice was stated generally, with no model version named, in the expected answers used to evaluate the RAG (Retrieval Augmented Generation) system in the Claude Cookbook guide of July 2, 2024.